**Newbie here. How do the entries differ when I put Anthropic's ready-made Skills next to one I uploaded myself in a Claude Messages API request?**

They differ in `type` and in the style of `skill_id`, and both kinds sit in the same `container.skills` array. A pre-built Agent Skill takes `"type": "anthropic"` and a short ID such as `xlsx` or `pptx`. An uploaded one takes `"type": "custom"` and its generated ID. Either can set `"version": "latest"`. Skills run through the code execution tool, so the request lists that tool in `tools`. In Python:

```python
client = anthropic.Anthropic()

response = client.messages.create(
    model="claude-opus-5-6",
    max_tokens=4096,
    container={
        "skills": [
            {"type": "anthropic", "skill_id": "pptx", "version": "latest"},
            {
                "type": "custom",
                "skill_id": "skill_01AbCdEfGhIjKlMnOpQrStUv",
                "version": "latest",
            },
        ]
    },
    messages=[{"role": "user", "content": "Build a slide deck for the product launch"}],
    tools=[{"type": "code_execution_20250825", "name": "code_execution"}],
)
```